**Leaving room for a reply without saying sorry**

Hannah, a wedding florist, supplies an event venue that is late again. The venue may have a real question about the bill, and she wants to allow for that, but each draft she writes ends up apologizing for the bother.

A model sentence appears in the firm reminder example of the invoice-chase skill, part of Anthropic's Small Business plugin. After stating what is owed and giving a deadline, the sample email to a repeat late payer says:

> If there's a question about this invoice, reply to this email and I'll sort it out quickly.

The example lists this among the reasons the email works: it leaves the customer a professional out, a dignified way to raise a question, without being apologetic. Hannah can place a similar line just above her name and cut the apologies.